**After our Chrome instance moved to a different container, the Python SDK raised no warning about `file_upload`. Can I read that as "still safe"?**

No. The beta browser toolset in the Claude Python and TypeScript SDKs can't detect that a browser is remote, so silence tells you nothing. `BetaLocalFilePolicy` (`BetaNodeFilePolicy` in TypeScript), the path check that ships with the SDK, inspects the filesystem of the process running the SDK. Your Chrome now reads and writes its own filesystem, which that check never sees.

Keep `file_upload` off for this browser. Enable it only once your driver, the code that operates the browser, supplies its own `BetaFilePolicy` that checks upload paths in the place where the browser actually runs.